A network engineer named Oskar tells the app team that labels like "bad" or "good" are no use to him, and that he needs delay and lost-packet figures. In the Zoom Meeting SDK for Windows, detailed statistics such as latency and packet loss come from `ISettingService`. The app creates that service with `CreateSettingService(&settingService)` and then calls `GetStatisticSettings()` on it to obtain an `IStatisticSettingContext*`, the object that answers statistics queries.

```cpp
ISettingService* settingService = nullptr;
CreateSettingService(&settingService);

if (settingService) {
    IStatisticSettingContext* statsSettings = settingService->GetStatisticSettings();

    if (statsSettings) {
        ASVSessionStatisticInfo videoInfo;
        statsSettings->QueryVideoStatisticInfo(videoInfo);
    }
}
```

Both pointers are checked for null before use: first `settingService`, then `statsSettings`. This sequence follows the service quality example in the Zoom plugin of Anthropic's knowledge-work-plugins repository, and it gives Oskar's team numbers to report to him.